A terminated plaintiff with unpaid-overtime exposure is, by the account of one Anthropic legal skill, the most litigated wage-and-hour fact pattern in states with high exempt salary thresholds. The skill warns that firing a worker misclassified as exempt hands them a ready-made claim under the Fair Labor Standards Act (FLSA) and state wage law, carrying liquidated damages and attorneys' fees, plus Private Attorneys General Act (PAGA) exposure in California. It adds that a separation agreement might not cleanly release this. The claims appear in the misclassification warning of termination-review, in the employment-legal plugin.